# Decision guide: which section of "Building with the Claude API" fits your problem

Claude Academy's course "Building with the Claude API" groups its lessons by topic. This guide matches four common needs to the section that covers them.

**You want to measure how well a prompt performs.** Go to Prompt evaluation. After an introductory lesson, it presents a typical eval (evaluation) workflow, then generating test datasets and running the eval. Two grading approaches each get a lesson: model based grading and code based grading.

**You want to write a better prompt.** Choose Prompt engineering techniques. It opens with a lesson on prompt engineering, followed by Being clear and direct, Being specific, Structure with XML tags, and Providing examples.

**You want to build retrieval over your own text.** The section is RAG and Agentic Search. It introduces Retrieval Augmented Generation (RAG), then teaches text chunking strategies and text embeddings. One lesson describes the full RAG flow and the next implements it. BM25 lexical search and a multi-index RAG pipeline finish the section.

**You want to work with images, PDFs, citations or caching.** These topics belong to Features of Claude. That section holds lessons on extended thinking, image support, PDF support and citations, three lessons on prompt caching (the feature, its rules, and caching in action), and one lesson on code execution and the Files API.

Prompt evaluation comes before Prompt engineering techniques in the course order, and RAG and Agentic Search comes before Features of Claude.